The `review-pr` command in the anthropics/claude-cookbooks repository lays out its work on a pull request (PR) as six numbered steps:

1. Check out the PR.
2. Gather PR context.
3. Review the code changes.
4. Present the review to the user.
5. Ask about posting the review.
6. Post the review, if the user approves.

The last step is conditional: the review goes to GitHub only when the user has confirmed it in step 5.